Years of one-off middleware sit in front of the agents at a publishing house, and Henrik has inherited all of it. He expects to move to a standard approach eventually and wonders whether anyone will explain how to get from hand-rolled filters to the new model.

Such guidance falls within the scope of the Model Context Protocol (MCP) Interceptors Working Group, which plans interceptors, meaning validators and mutators for agent context, as a new MCP primitive. Its documentation scope covers four subjects: interceptor authoring, deployment models (in-process, sidecar, remote service), chain configuration, and migration guidance from ad-hoc middleware approaches. The last subject is Henrik's case, and the other three cover writing interceptors, placing them, and arranging them. The charter of 2026-04-21 described these specification sections as in-scope work while SEP-1763 was in Draft, so he should not assume finished guides existed then.